**Got `external_storage_in_use` on delete. Meaning?**

The Claude API's beta Delete External Storage endpoint returns `external_storage_in_use`, with HTTP status 400, when the External Storage is `active` or `draining` and your request therefore did not erase it. You'll find the code in `error.details.error_code`, and the error message explains the next step to take.

The two states differ in one important way. If the storage is `draining`, the same delete may have set off a removal that can't be undone, even though it returned an error. Get the storage and read `status.removal_started`; if it's true, call `DELETE /v1/organizations/external_storage/{external_storage_id}` again later to complete the removal.